**Q: Full model list for Resumable Messages, please. Does Google managed differ from Anthropic managed on Google Cloud?**

The two lists match. Resumable Messages (continuing a paused response with a resumption token, beta header `resumption-2026-10-08`) are in beta on the Messages API for the same 14 models on the Claude API, Claude Models on Google Cloud (Anthropic managed), Claude Models on Google Cloud (Google managed) and Microsoft Foundry (hosted on Anthropic):

- Claude Fable 5.2, 5.1 and 5
- Claude Mythos 5.2, 5.1 and 5
- Claude Opus 5.6, 5.5, 5 and 4.8
- Claude Sonnet 5.6, 5.5 and 5
- Claude Haiku 5.5

Amazon Bedrock, Claude Platform on AWS and Microsoft Foundry (hosted on Azure) have their own, shorter lists.